`disable_parallel_tool_use` is a setting inside `tool_choice` in a Claude API request. With the computer use toolset (`computer_toolset_20260801`), setting it to `true` makes Claude return at most one member `tool_use` block per turn, where a member is an individual action such as `left_click` or `screenshot`. Use it when the agent loop, the code that runs Claude's tool calls, can execute only one action for each round trip.